**Q: I'm filling in the privacy section for my App Store listing. My app calls Claude Opus 5.6 from the device using App Attest. Does Anthropic keep anything?**

Yes. Claude Opus 5.6 is a Covered Model, as is Claude Fable 5.2, and Covered Models require 30-day data retention. When your App Attest app calls one through the Claude API, Anthropic retains the request and the response. The retained request includes the earlier messages it contains, so prior conversation turns sent with it are kept as well.

Declare this retention in two places: your App Store privacy details and your privacy policy. App Attest itself is used through the Claude for Foundation Models Swift package, which is in beta and requires the OS 27 betas.